# Lab Exercise: Observe and Control a Claude Opus 4.6 Coding Run

**Goal.** Have Claude Opus 4.6 write a command that merges two CSV exports, then compare a single run with a chained one.

**Part 1: One request.** State the task and let the agent finish. With adaptive thinking and subagent orchestration, the model handles most multistep reasoning internally, so no outside sequencing is needed. List any new files afterward and sort them into two groups.

- *Scratch files.* Claude's latest models sometimes write temporary files while testing and iterating, often Python scripts. These can improve results in agentic coding.
- *Overengineering.* Claude Opus 4.5 and Claude Opus 4.6 tend to add extra files, unnecessary abstractions, or unrequested flexibility.

**Part 2: Adjust the prompt.** If you would prefer fewer leftover scratch files, add:

```text
If you create any temporary new files, scripts, or helper files for iteration, clean up
these files by removing them at the end of the task.
```

If you saw overengineering, add specific guidance toward minimal solutions. Anthropic's sample permits only changes that are "directly requested or clearly necessary" and sets this standard: "The right amount of complexity is the minimum needed for the current task."

**Part 3: Chain it.** Prompt chaining splits a task into sequential API calls. Build the most common version, self-correction:

1. Call one: Claude drafts the merge command.
2. Call two: Claude reviews the draft against your criteria, for example "handles differing column order" and "adds nothing unrequested".
3. Call three: Claude refines the draft according to the review.

Save each response. Separate calls give you a place to log, evaluate, or branch, such as skipping call three when the review finds nothing.

**Write-up.** Explicit chaining is useful when you need to inspect intermediate outputs or enforce a specific pipeline structure. State whether either condition applied to your task.